**Q: What actually kicks off each next step in Anthropic's AI-native SDLC playbook? I've run ticket-driven pipelines for years and want the specific triggers.**

A commit does: each stage of the playbook's software development lifecycle (SDLC) ends by committing an artifact, and that commit initiates the next stage. Four triggers are spelled out. An accepted `intent.md`, the file from the Plan stage, triggers the requirements and design pass. An approved `spec.md` triggers plan mode. A merged PR triggers the pipeline. A breached control band in production writes the next `intent.md`, which continues the loop. Teams first prompt each step by hand, and the loop where each accepted artifact fires the next gate is the end state.